A HIPAA configuration request for Claude in Microsoft Foundry goes through the customer's Anthropic account team. The configuration is enabled on an Azure subscription, and it is among the conditions for HIPAA readiness, Anthropic's arrangement for organizations handling protected health information (PHI). To learn the requirements and see which features are covered, read the HIPAA Implementation Guide at https://trust.anthropic.com/resources.